An admin whose console settings have no effect on a developer's Claude Code should check whether that machine already has a Claude Code managed setting. Any such setting makes Claude Code on the computer skip the console, and the one exception is when those managed settings name the admin's organization. This behavior belongs to the Enterprise Admin Console beta for Claude Code, announced November 20, 2026.